A 15-second launch video passes through several stages, from a brief to a storyboard, images, video clips and a soundtrack, and each comes from a different kind of generative model. Enterprise teams on the AI creative platform Magnific can cover that whole path in a single conversation. An agent lays out the steps, selects generation models, invokes the platform's tools for images, video, audio and upscaling, then checks the output and revises it. That agent is Magnific Agent, with Claude as its reasoning model.